**Troubleshooting: an MCP tool returns an error or incomplete data in self-hosted Claude Managed Agents**

These entries apply to a self-hosted Claude Managed Agents server that calls tools on Model Context Protocol (MCP) servers, which are services that expose tools for agents to use in other systems.

*Symptom: the agent sees an error where a large tool result was expected.*

Check how big the MCP server's response is. The self-hosted server refuses responses that exceed 8 MiB, and when that happens the model reads an error instead of the tool's result. If you control the tool or the request, have it return less data so that the response stays within 8 MiB.

*Symptom: the tool call worked, but the agent seems aware of only some of the data.*

Long results are shortened. Even though the server keeps as much as 8 MiB, the model might be given only part of it to read. A response that is accepted by the server can still be too long to reach the model whole.

*Symptom: the server is keeping more of each tool result than you want.*

Lower `mcp.max_result_bytes` in the MCP server settings. That setting is the control for storing less.

*Symptom: an agent loses access to an OAuth-protected MCP server after a while.*

Look at token refresh here. Credentials that MCP servers require are stored in vaults, and OAuth tokens go in an `mcp_oauth` vault credential. The server can refresh the access token only if the token endpoint's exact hostname is in `mcp.allowed_hostnames`. Without that entry, access ends when the token expires.